The backend of an event-ticketing site is written in TypeScript, and its developer wants Claude to draft blurbs for new concerts. He is looking for the right npm package and the smallest call that proves the connection works.

For Claude Platform, that package is the Anthropic TypeScript SDK, published as `@anthropic-ai/sdk`:

```bash
npm install @anthropic-ai/sdk
```

He imports `Anthropic`, constructs a client with `new Anthropic()`, and awaits `client.messages.create`, which calls the Messages API. The parameter object names Claude Opus 5.6 by its ID and spells the token limit `max_tokens`, with an underscore.

```typescript
import Anthropic from "@anthropic-ai/sdk";

const client = new Anthropic();
const message = await client.messages.create({
  model: "claude-opus-5-6",
  max_tokens: 1024,
  messages: [{ role: "user", content: "Hello, Claude" }]
});
console.log(message.content);
```

Claude's reply arrives in `message.content`, and the concert details can then replace the greeting.